Midway through a semester-long thesis-feedback conversation on Claude Opus 5.6, someone corrected an early message, and now each request returns a 400 `Invalid signature in thinking block`. The student wants this thread rescued.

The Claude API allows a one-time recovery by either of two routes. The first is stripping: remove the thinking block that the error names and every thinking block after it, leaving text and tool calls untouched. If the history contains `role: "system"` messages, or two messages in a row with the same role, all thinking blocks must go, including earlier ones.

The second route is setting `prefix_mismatch_behavior: "drop_block"`. It works only with thinking on, so it cannot be combined with the `between_tools` mode of Claude Sonnet 5.5.

Neither route replaces the lasting fix, which is to stop editing history and only append to it.